A team that has no Mythos access of its own can still have Mythos hunt for vulnerabilities in the applications it builds, according to a vendor listed on Claude Marketplace. The hunting is done with the vendor's harness, and the customer is not required to hold access itself. Chainguard makes this offer and labels it "Mythos without Mythos access."